An electronics-troubleshooting forum bot logs every event name it receives from Claude's streamed replies. After the developer turns on reasoning, the handler needs branches for that new output, and the question is which names to match.

When thinking is streamed through the Claude Messages API, its output arrives in two kinds of events: `thinking_delta` and `signature_delta`. They are separate from `text_delta`, which carries the answer text, and from `input_json_delta`, which carries tool input. A handler written only for those last two has no branch for thinking output, so the bot adds `thinking_delta` and `signature_delta` to the types it recognizes.

Thinking forms its own content block type, `thinking`, alongside `text` and `tool_use`. That matters when a connection drops: a thinking block can't be partially recovered, and streaming resumes from the most recent text block.